Transcripts are bulk output, so the default commit of a Claude app eval omits them. There is one case where the extra files pay off: the team regards the transcripts as evidence in their own right and wants them stored in the repository. For that case `/claude-api build-eval`, the claude-api skill's eval workflow, offers the recommended contents (runner, inputs, grader, `.claude/hillclimb/<flow>/`) plus `traces/`, under the name "Commit the eval and transcripts".